**Deciding whether an agent loop continues or stops**

After each Claude API response, an agent loop has one decision to make: go around again or exit. Only one situation calls for another pass, namely when Claude has asked for tools and needs their results. If Claude has finished, the code prints the final text and leaves. If the reply ended some other way, for example by hitting the token limit or refusing, the code has to leave as well. All three cases are read from the `stop_reason` field, here in the Anthropic Python SDK:

```python
response.stop_reason == "tool_use"   # run tools, loop again
response.stop_reason == "end_turn"   # done: print text, break
# anything else, such as "max_tokens" or "refusal": break
```